**Fact sheet: where Claude Managed Agents tools run**

Claude Managed Agents is a beta feature, and its beta header is `managed-agents-2026-04-01`. An agent receives the built-in toolset when its creation request has a tools entry of type `agent_toolset_20260401`. No tool-by-tool opt-in follows: the tools are enabled from the start, and you disable those that you do not want.

| Platform | Status | Built-in web tools |
| --- | --- | --- |
| Claude API | beta | `web_fetch` and `web_search` |
| Claude Platform on AWS | beta | `web_fetch` and `web_search` |
| Amazon Bedrock | beta | not available |

The `web_fetch` tool gets the content of a URL, whereas `web_search` searches the web for information. An agent on Amazon Bedrock that has to search can do so with AWS's Web Search Tool through Amazon Bedrock AgentCore Gateway.

**Models.** The supported list is longer than this selection, which groups some of its entries by family:

- Opus: `claude-opus-5-6`, `claude-opus-4-8`, `claude-opus-4-5-20251101`
- Sonnet: `claude-sonnet-5-6`, `claude-sonnet-4-6`
- Haiku: `claude-haiku-5-5`, `claude-haiku-4-5-20251001`
- Fable: `claude-fable-5-2`
- Mythos: `claude-mythos-5-2`

**Stored data.** Agents use their tools within sessions, which are stateful resources. A session's transcript remains in storage until you delete it. Zero data retention (ZDR) does not cover the feature; the one exception is self-hosted Managed Agents under Legacy ZDR.